A caller working through a long result set from an MCP list or search tool needs to know how many matches exist, how many it just received, and where to resume. Anthropic's mcp-builder skill answers this in its SDK v2 guide for Node/TypeScript servers. The tool takes `limit` and `offset` as input. Alongside the items, it returns `total`, `count`, the current `offset` and a `has_more` flag. The starting point of the following page is sent only if results are left, under the name `next_offset`.